**Q: A colleague told me 70% is enough to pass the final quiz in Claude Academy's AI Fluency for Small Businesses. Is that right?**

No, 70% falls short. The final quiz of AI Fluency for Small Businesses requires a score of 80% or higher to pass. A score of exactly 80% counts as a pass, and anything below it does not. The quiz has 7 questions and is listed at 5 minutes. Reaching the 80% mark matters for the credential too, because the completion badge is added to your account once you pass.